A colleague tells Owen, a support engineer, that Claude Code can dump its memory state for troubleshooting. Owen types `/` in his session, scrolls the list, finds nothing of the kind and concludes that his installation lacks the feature.

The command is `/heapdump`, and Claude Code hides it from the `/` command menu. Browsing the menu does not reveal it, so Owen has to type the whole name:

```
/heapdump
```

It writes a JavaScript heap snapshot and a memory breakdown to `~/Desktop`, or to his home directory if that folder doesn't exist, for diagnosing high memory usage. If he goes on to report a memory issue, he should attach only the `-diagnostics.json` file. The `.heapsnapshot` file can contain his full conversation and credentials, so he should not share it.